The session account, an email address, git config, the operating-system user and a file's metadata can each suggest a person's name, and none of them may be used to say who approved something in a Claude for Manufacturing workflow. Only the name the person actually gave goes on an approval, a decision, a confirmed rate or a selection record. This requirement comes from `shared/replies.md`, the file of reply rules shared across all skills of the Claude for Manufacturing plugin in the anthropics/claude-plugins-official repository.